**The `plannedStarts` warning in MCP Inspector rate-limited load tests**

`plannedStarts`, a summary field present in MCP Inspector load tests run with `--load-rate`, sets the bar for a warning: if fewer than 90% of the planned starts happened, a message goes to stderr. `--quiet` suppresses it. The warning exists because a server too slow for the target rate can show healthy latency even though most of the planned load never ran. Respond by raising `--load-concurrency` (the most calls in flight at once), lowering the rate, or switching to open loop with `--load-open-loop`.

```bash
mcp-inspector --cli <server> --method tools/call --tool-name search \
  --tool-arg query=mcp --load --load-rate 50 --load-concurrency 20
```